**Q: Our startup is switching from my personal Claude Max subscription to a Team plan. I assume the Console link for API credits just carries over?**

It doesn't carry over. Upgrading from Claude Max or Ultra to Team ends the link between your Claude Console organization and the old plan. The team's API credits must be claimed separately, and a Team owner can do so once the Team plan has been active for 7 days. To claim, the Primary Owner or an Owner opens **Organization settings > Billing** on claude.ai and picks a Console organization in the **API credits** section. That person also needs the Admin or Billing role in the chosen Console organization.